Automated monitoring is not something that gap analysis in the AI Governance plugin (`ai-governance-legal`, from Anthropic's claude-for-legal repository) provides, because the analysis starts only when a user supplies a regulation or guidance document to `reg-gap-analysis`. A team that wants monitoring to be automated is advised by the plugin's README to pair this manual analysis with a second plugin, on the condition that it is installed: `regulatory-legal`.